Did the failed attempt half-apply? An engineer at an EV-charging network asks this after his change was rejected, and he searches the organization's history for a trace of it. He finds nothing and worries that logging is broken.

Both observations have a plain explanation on the Security posture page in claude.ai. When the page refuses to save an attestation (the value a member records on a control) because its comment is hidden from the organization or couldn't be loaded, the attestation stays exactly as it was. The Activity Feed also records no activity for the refused save, so an empty search is expected.

He has nothing to roll back. He also cannot use the Activity Feed to learn whether a colleague hit the same refusal. This covers the two comment-related messages; the page can refuse a save for other causes with other messages.